**Troubleshooting: no workbook appears after an Excel Skill request**

*Setting:* Python code adapted from the Claude Cookbook notebook "Claude Skills for financial applications" (October 15, 2025) calls `client.beta.messages.create` with `claude-sonnet-5-5` and the Excel Skill (`xlsx`), using Anthropic SDK 2.0.0 or later, but the output folder has no spreadsheet.

**Check that the code downloads the files.** Saving is a separate step after the request. The notebook's helper, `create_skills_message`, ends with these lines and hands back both the API response and the download results:

```python
results = download_all_files(client, response, output_dir=str(OUTPUT_DIR), prefix=prefix)
return response, results
```

`OUTPUT_DIR` is the destination folder, and `prefix` is the prefix for the downloaded files.

**Check the import.** You will not find `download_all_files` in the Anthropic SDK. It comes from `file_utils`, a module that belongs to the cookbook, and the notebook adds its parent directory to the import path first:

```python
sys.path.insert(0, str(Path.cwd().parent))
from file_utils import download_all_files, print_download_summary
```

**Inspect the results before declaring success.** With the download results stored in `excel_results`, print the summary, then test that the list is not empty and that its first entry succeeded:

```python
print_download_summary(excel_results)
if len(excel_results) > 0 and excel_results[0]["success"]:
    print("Workbook created")
```

**Compare the request with the recommended size.** In the authors' testing, 2-3 sheets per workbook worked reliably and generated quickly. If the prompt asks for a complex dashboard, split it into focused files such as `financial_pnl.xlsx`, `balance_sheet.xlsx` and `kpi_dashboard.xlsx`. Create and enhance them sequentially, an approach called the pipeline pattern, and merge them with pandas or openpyxl if one file is required.